Content moves from Anthropic's private source repository to public view only when a person carries it across. Following internal instructions stored in that private repository, a maintainer takes a clean checkout of its `main`, exports from it and looks over the whole diff. The commit and the push that come afterward are also done by hand. This manual route is how the public GitHub repository anthropics/claude-code-playground gets published.